**Missing units on Claude Code metrics in Prometheus**

Cost, token, and active time metrics from Claude Code normally carry the OpenTelemetry units `USD`, `tokens`, and `s`. If those units are absent while the metric names look the same as always, Claude Code dropped them on purpose to keep the scraped output valid in Prometheus text format. A combined setup such as `otlp,prometheus` retains them. The omission applies only when Prometheus is the single exporter named in this setting:

```bash
export OTEL_METRICS_EXPORTER=prometheus
```